After someone added `--format raw` to a working command, a status check for an aquarium's visitor-guide agents began producing an empty file and a failure code:

```bash
ant beta:agents list --transform name --format raw > names.txt
```

In the `ant` CLI, `--transform` applies a GJSON path to the response. With `--format raw`, a list command runs that path against the whole response body instead of each item, just as a command returning one resource does. If the path matches nothing in a body, the command fails: an error and the body go to stderr, stdout stays empty, and the exit code is 1. Reading stderr shows the body that the path has to match.

This failure happens after the request was sent. A command that creates or changes a resource still makes its change, even though it exits with code 1.